**Fixing "Claude can't work with you" when yours is the only paired Claude organization**

Claude Tag's notice "Claude can't work with you in this conversation" appears to a sender in a Slack channel shared across workspaces in an Enterprise Grid. If no other Claude organization is paired in the Grid, you have two fixes. You can add the sender to a workspace that's paired to your Claude organization, or you can pair the sender's workspace to your organization. When the fix has worked, the sender's next mention of Claude doesn't get the notice.